# Reference card: terms you meet when setting up Claude token counting

**Token counting.** A Claude Platform feature that reports how many input tokens a message contains before it is sent. The number is an estimate and might differ by a small amount from the tokens used at message creation.

**`count_tokens`.** The method that performs the count in the Anthropic Python SDK:

```python
import anthropic

client = anthropic.Anthropic()

response = client.messages.count_tokens(
    model="claude-opus-5-6",
    messages=[{"role": "user", "content": "Name three rivers in Europe."}],
)

print(response.json())
```

**`CountTokens`.** Amazon Bedrock's own API, and the way to count tokens on Amazon Bedrock (bedrock-runtime). Only Claude Opus 4.6, Claude Opus 4.5, Claude Sonnet 4.6 and Claude Haiku 4.5 can be counted there.

**Claude Platform on AWS.** A platform where token counting is available for the Messages API on all models, as it is on the Claude API.

**Microsoft Foundry.** Another platform whose token counting coverage equals the Claude API's: the Messages API, all models.

**Managed Agents.** An API that has no token counting. A developer who needs a count before sending a request gets it on the Messages API side.

**Zero data retention.** A data handling category for which `/v1/messages/count_tokens` is eligible. Restrictions apply to Covered Models.

**HIPAA readiness.** A second data handling category. The `/v1/messages/count_tokens` endpoint is eligible for it as well.